The Claude API is ready for use in a commercial application as soon as usage credits have been purchased for the Claude Console account. Buying the credits is the final step of getting started: it follows creating the organization, describing the organization and its use case, and entering payment details. With the account funded, you can use the API in your product.